A sales trainer wrote an onboarding handout last quarter that lists the commands new reps type for call notes, morning rundowns and forecasts. The add-on those commands belong to has since had a major update, and she fears the handout is now useless.

The names on it still work. In version 2.0 of Anthropic's Sales plugin, from the anthropics/knowledge-work-plugins repository, nine existing skills keep their names: `account-research`, `call-summary`, `forecast`, `call-prep`, `daily-briefing`, `draft-outreach`, `pipeline-review`, `competitive-intelligence` and `create-an-asset`. They were rebuilt on the new skills that took the plugin from 9 to 36. Her handout does need two corrections, since `create-an-asset` and `forecast` behave differently in 2.0: the first now builds decks, one-pagers and leave-behinds, and the second writes a commit, best-case and pipeline narrative.